**As I understand it, every reg-feed-watcher run closes with the same five fixed options. Correct?**

That is mistaken. The reg-feed-watcher skill in Anthropic's claude-for-legal regulatory-legal plugin does tell Claude to finish with a next-steps decision tree, following the `## Outputs` section of the plugin's CLAUDE.md configuration file. Five default branches exist: draft the X, escalate, get more facts, watch and wait, and something else. The skill calls them "a starting point, not a lock-in," though, and directs Claude to customize the options to whatever the feed check just produced. The choice among the options belongs to a person. In the skill's words, "The tree is the output; the lawyer picks."